OpusClip's page in the Claude marketplace lists 24 tools for the plugin, and every tool name begins with the prefix `opusclip_`. Three of them are `opusclip_whoami`, `opusclip_get_usage` and `opusclip_list_brand_templates`. The OpusClip plugin is described in its listing as turning long videos into short clips inside Claude.